`pr-url` is an output of the `bump-plugin-shas` action in `anthropics/claude-plugins-community`. The action commits all passing SHA bumps for external marketplace entries to one branch and opens or updates a single pull request, and `pr-url` contains the URL of that pull request. If the run found nothing to bump, the output is empty.